**Q: A colleague told me that setting `CLAUDE_CODE_MAX_CONTEXT_TOKENS` always means giving up compaction in Claude Code. Our gateway ID is `claude-sonnet-latest`. True?**

No. If Claude Code doesn't recognize the model ID and the ID doesn't contain `[1m]`, `CLAUDE_CODE_MAX_CONTEXT_TOKENS` applies on its own, and proactive compaction continues at the context window you declared. You don't need a second variable.

Check your version, though. For an ID such as `claude-sonnet-latest`, this behavior requires Claude Code v2.1.324 or later.

Your colleague's claim fits a different case: when the ID resolves to a model Claude Code does recognize, the variable takes effect only alongside `DISABLE_COMPACT`, and that setting disables all compaction.